Meridian Connector for QuickBooks, a plugin on the Claude marketplace, can connect multiple QuickBooks Online companies to the same agent. Its listing calls this "great for booking intercompany JEs", where JEs means journal entries. Access is set per company: the user chooses read-only or read-write access separately for each QuickBooks Online company that is connected.